**What "interleaved" means in interleaved thinking**

Interleaved thinking refers to Claude reasoning after each tool result while it is using tools. Thinking in general is the work Claude does on a problem ahead of its answer. The interleaved form places that work between tool steps as well, so on Claude Platform a tool-using task can alternate between receiving a result and thinking about it.